The Beautiful.ai plugin, found in the Claude marketplace on claude.com, builds and edits presentations in the chat and gives several ways to take a deck further. As its listing describes, a deck can be exported in two formats, PDF or PowerPoint. The user can also share the deck or open it in the editor.